**First support for Organization API endpoints in the C# SDK**

C# applications gained access to Organization API endpoints through the Anthropic C# SDK on 2026-08-26. That day's release also extended the ways thinking can be displayed, with one new mode offered in beta. The new display mode was named `updates`, and the release that carried both features was version 12.43.0.